**`@` session mentions and `SendMessage` in Claude Code 2.1.232**

`SendMessage` is the tool Claude uses in Claude Code to send a message to another Claude session. Release 2.1.232 connected it to the prompt: typing `@` lets the user mention another session by name, and Claude then calls `SendMessage` to reach that session directly. The tool's addressing changed too. Given a bare name that exactly matches one live session, it began delivering the message, where it had earlier asked for confirmation with a ref first.